An advisor setup, in which an executor model does the task and consults another model for advice, can cost more than running the stronger model directly when consults are frequent. On the Chartography chart-reading benchmark, a low-effort Claude Opus 5 executor consulted a Claude Fable 5.1 advisor on 88% of tasks. It scored 65.0 at $0.47 USD a chart. Claude Fable 5.1 alone at `medium` scored 67.5, a match within run-to-run noise, and the pairing cost about 1.8 times as much per task.